Every morning, Lukas pastes the same export line into a fresh terminal on his MacBook before starting Claude Code, because his startup pays through its API account. He would like the key to be in place without the ritual.

He can set `ANTHROPIC_API_KEY` permanently by adding it to his shell's configuration file. With zsh, the default shell on macOS:

```bash
echo 'export ANTHROPIC_API_KEY="your-api-key-here"' >> ~/.zshrc
source ~/.zshrc
```

For bash on macOS or Linux, the file is `~/.bash_profile`:

```bash
echo 'export ANTHROPIC_API_KEY="your-api-key-here"' >> ~/.bash_profile
source ~/.bash_profile
```

The first command appends the export line, and `source` applies the change. A key saved this way is easy to forget. Claude Code prioritizes it over a subscription login and charges its account at API pay-as-you-go rates, so Lukas would need to remove the line before relying on a Claude subscription.